A warehouse manager has asked Tomasz, a contract developer, for a stock summary that staff can view on screen, save for later, and hand to accounting as a spreadsheet and to customers as a PDF. He builds with DevExpress and wonders whether a single Claude add-on deals with all of those jobs.

The Claude marketplace listing for the Dx Reporting plugin names each of them. It says the plugin covers runtime report creation, web and desktop viewer/designer integration, safe *.Designer.cs edits, report storage, customization, and export to PDF, XLSX, DOCX and more. For Tomasz, on-screen viewing matches viewer integration, saving matches report storage, and the two hand-offs match XLSX and PDF export. He can add the plugin with the listing's "Add to Claude" link.